**Q: What happens if someone opens a Code session on a remote machine and the sandbox won't start there? Can I block that?**

By default, the session runs without the sandbox and with a warning. Claude Desktop on 3P controls this with `sshHostSandboxUnavailable`, an enum available since version 6.28899.2. The value `warn` gives the default behavior. The value `refuse` stops new SSH sessions where the sandbox cannot start, and it also stops all of them on Windows hosts, so check which hosts your users need before choosing it.

The key's protection has limits. It does not protect against the host's account, repository settings, hooks, MCP servers, `!` commands, or approved terminal commands.